**Built-in guard: prompts and callbacks still happen**

With the built-in guard loaded, Claude Code by default keeps its prompts when a mod that isn't your organization's approves Claude's tool call. You're still prompted for a call that an ask rule, a `PreToolUse` hook, or `permissions.blockReadsOutsideWorkingDirectories` would prompt for. A call that your `--permission-prompt-tool` or Agent SDK `canUseTool` callback would be asked about is still put to that tool or callback. The guard loads by default given managed settings, a `managed-mcp.json` file, or a Team or Enterprise `/login` as the session's credential.